**Keeping the previous version around as a fallback**

A team rolling out the newer computer use tool might want to leave the previous definition in the same request in case something goes wrong. The Claude API does not allow that pairing. It also rules out any other tool whose name is `computer`, which matters if the team's own tool list already uses that word. Both restrictions attach to the `computer_toolset_20260801` entry: it can't be declared together with a `computer_20251124` entry (the earlier version that needs a beta header) or with another tool named `computer`.